Writing SQL and exporting reports are two ways a brand's staff might get answers out of purchase data. Marketing, insights and operations teams have another route: asking Claude in plain English about the verified purchases that consumers have shared with their brand through Subtotal. The plugin that makes this data available inside Claude is Subtotal: For Brands, listed in the Claude marketplace.